A newsroom's tools team tracks Claude's Slack add-ons in a spreadsheet that someone fills in by hand. They would prefer a version-controlled list and a script that compares it with what is configured.

The Bundle plugins endpoints of the Claude Tag API cover both halves: they get and update the plugins of a Claude Tag Bundle, which gives Claude tools in its attached Slack channels and workspaces. The API is in beta for Claude Enterprise organizations only, and the API reference places these endpoints under `organization/claude_tag/bundles/plugins`. An Enterprise Admin API key needs `read:claude_tag` to read and `write:claude_tag` to change. In Python:

```python
client = anthropic.Anthropic()

current = client.beta.organization.claude_tag.bundles.plugins.retrieve(
    "capp_011CZkZjLP1cWxj5EtMmdgbq"
)

client.beta.organization.claude_tag.bundles.plugins.update(
    "capp_011CZkZjLP1cWxj5EtMmdgbq",
    plugin_ids=[*current.plugin_ids, "plugin_01Mr2wP7sU3aJ8vX5cY6nS9t"],
)
```

The update replaces the entire list, which is why this script starts from a fresh read.